A developer may already be using Claude Code in the terminal under some other account when the time comes to switch to a Claude Team or Enterprise subscription. The switch calls for choosing a login method again, this time the one named "Claude account with subscription". The command that brings up that choice in Claude Code is `/login`.